`scriptPath` is a parameter that the Claude Security plugin's continue-scan recipe tells Claude never to pass when it repeats the `Workflow` call to resume a stopped scan in Claude Code. The ban holds even when a notice offers the parameter. According to the recipe, passing `scriptPath` runs the session's copy of the script instead of the plugin's own.